Pass rate and cost per task are the two numbers that judge a Claude API cost change, and they are read together. Both come from re-running the eval that covers the traffic class the change affects. A drop in cost per task counts as an optimization only when accuracy holds. When the change saves money and gives accuracy back, it is reverted, and the reason for the revert is written down.